Sixteen tools, split 13 and three, make up one crypto analytics plugin in the Claude marketplace. The larger group retrieves data, is read-only, and draws on API credits. The smaller group handles feedback, costs nothing, and has no ability to trade or move funds. The plugin is Nansen, the credits are Nansen API credits, and using it means signing in with a Nansen account.